Before sprint planning, the lead of a bike-share support tool wants a list of what to request from other teams. The goal is for the tool's server to reach Claude using the identity it gets from Okta.

The feature is Workload Identity Federation (WIF), where a workload swaps an Okta-issued JWT for a short-lived Claude API access token. The list has three requests:

- From the Okta administrators: an Okta organization with API Access Management enabled, because custom authorization servers require it and WIF requires a custom authorization server.
- From the Anthropic organization's administrators: permission to create service accounts, federation issuers and federation rules in the Claude Console.
- From the network team: a workload that can request a token from Okta's `/v1/token` endpoint and can reach `api.anthropic.com`.

Whoever does the setup should also be familiar with those three WIF concepts: service accounts, federation issuers and federation rules.